Simpler implementation and greater web scalability come from different designs when you connect Claude ticket routing to a support system. The simpler build fetches tickets on a schedule, at the price of depending on how often it fetches: overly frequent pulls might waste calls, and infrequent ones might be slow. That design is pull-based. The more web-scalable build receives webhook events from the ticket system and requires exposing a public endpoint. That design is push-based.